**Q: A company I'm reviewing bought a competitor and has deal costs all over its income statement. Which of those can go back into EBITDA under datapack-builder?**

Transaction fees and integration costs can be added back, according to the datapack-builder skill in Anthropic's investment-banking plugin. Ongoing integration investments cannot, so spending that continues has to be separated from the rest. For whatever is added back, the skill asks for specific amounts documented by type and a cited source for each adjustment. Acquisition-related costs are one of six common EBITDA adjustments that the skill lists for building data packs.